`estimated_tokens` is a beta field on the Claude API's `thinking_delta` stream events, enabled by the `thinking-token-count-2026-05-13` header. Its value is an increment: the approximate count of reasoning tokens produced since the previous estimate. It's `null` on an event that has no estimate. Summing the values gives a running total, so estimates of 150 and 200 mean about 350 tokens so far. Billed tokens come from `usage`, not from this sum.